Twice a year, six months apart, a new version of the Model Context Protocol specification is due. The usual day is the final Tuesday of March or of September. Anyone who needs the precise date checks the cycle's published calendar, where the release managers confirm it. This semiannual rhythm is defined in SEP-3398, "Release Cycle Updates," an MCP process proposal whose acceptance date was 2026-10-14.